**No open scripts and nothing unread**

After the last open script has ended and the agent has read everything available to it, a waiting agent's thread goes idle. A developer who interrupts the agent gets an idle thread with the same stop reason, so that value alone doesn't tell the two situations apart. Claude Managed Agents with async tools (beta) reports both with the stop reason `end_turn`.